**Q: In the MCP Inspector repo, the legacy subscriptions test server has `update_resource`, but `test-servers/configs/subscriptions-modern-http.json` doesn't. Oversight?**

The omission is deliberate. That config targets the modern era, the 2026-07-28 revision of MCP, in which connections are sessionless and per-request. Its handler is stateless and is constructed for each request, so it holds nothing between calls.

An `update_resource` tool there would apply its change to a throwaway server instance, and a later read of the resource would not show the update. That is why only the legacy counterpart includes the tool. The same limit applies to any modern test server you write with a stateless handler built per request.